**Questions and answers: Claude Code telemetry attributes that arrive without a switch**

*Which attributes does Claude Code always put on OpenTelemetry metrics and events?*
Three are always included when Claude Code has the value. `organization.id` is the organization UUID and needs an authenticated session. `user.email` is taken from the sign-in, although a cloud session takes it from its own credentials. `terminal.type` shows the detected terminal, for instance `iTerm.app`, `vscode`, `cursor` or `tmux`.

*Can I split usage by plan or seat?*
Yes, on v2.1.317 or later, where both attributes are included when available. A session with a claude.ai sign-in reports `anthropic.plan` as `pro`, `max`, `team` or `enterprise`. Only a claude.ai Team or Enterprise sign-in adds `anthropic.seat_type`, whose values are `premium`, `standard`, `usage_based` and `other`.

*Does `anthropic.provider` equal to `firstParty` prove that a session used the Anthropic API directly?*
No. The attribute, also from v2.1.317, names the API provider, with values such as `firstParty`, `bedrock`, `vertex`, `foundry` or `gateway` for a Claude apps gateway. A session on a Claude apps gateway or on another gateway at `ANTHROPIC_BASE_URL` can show `firstParty` instead. The companion attribute `anthropic.custom_base_url` resolves it. A value of `true` means a Claude apps gateway, `ANTHROPIC_BASE_URL` or a provider's base URL variable is sending requests somewhere other than the provider's own service.

*What extra data do self-hosted environments provide?*
From v2.1.341, `ccr.environment.id` (such as `ccpool_...`) is included when available. From v2.1.345, self-hosted sessions also include `client.platform`, which records where the session was started from, for example `web_claude_ai`, `scheduled_trigger` or `unknown`. The runner's ID, `ccr.runner.id`, also needs v2.1.341, but it does have a switch: `OTEL_METRICS_INCLUDE_SESSION_ID`, true by default.